`client.beta.sessions.events.send` delivers the `user.define_outcome` event that gives a Claude Managed Agents (beta) session its target result and rubric. In the Python SDK it follows `client.beta.sessions.create`, which needs an agent and an environment that were created separately. Below, `agent` and `environment` are those existing objects and `RUBRIC` is the markdown scoring text.

```python
session = client.beta.sessions.create(
    agent=agent.id,
    environment_id=environment.id,
    title="Financial analysis on Costco",
)

client.beta.sessions.events.send(
    session_id=session.id,
    events=[
        {
            "type": "user.define_outcome",
            "description": "Build a DCF model for Costco in .xlsx",
            "rubric": {"type": "text", "content": RUBRIC},
            "max_iterations": 5,
        }
    ],
)
```